A mid-conversation system message, written `{"role": "system", ...}` inside the `messages` list of a Claude API request, is restricted in what may come after it. It must either be the last entry in `messages` or be followed by an `assistant` turn. The feature works only on models that support it. In this Python list for the Anthropic SDK, the entry takes the final position:

```python
messages = [
    {"role": "user", "content": "What is the capital of France?"},
    {"role": "system", "content": "Terse mode enabled - keep responses under 40 words."},
]
```